**The `sec` field in a Hardware Buddy status ack**

`sec` is a field in the `data` object of the status ack that a Hardware Buddy device returns when the Claude desktop app sends `{"cmd":"status"}`. The device includes `"sec": true` once the Bluetooth LE link is encrypted. A device that doesn't bond either sends `false` or omits the field.

```json
{
  "ack": "status",
  "ok": true,
  "data": {
    "name": "Clawd",
    "sec": true
  }
}
```